Staff on a Claude Team or Enterprise plan can hand colleagues a set of instructions and files while keeping their own chats out of view. The way to do it is to share a project, the workspace that holds those instructions, files and chats, since its chats are not part of what gets shared. To reach the whole organization, though never outsiders, the project is made public. Both options depend on the organization's Owners, who choose whether project sharing and public projects are allowed.